**Testing a subagent's answer by trying to break it**

Suppose a subagent reports that a certain test is flaky. Anthropic's Python orchestration mode example for the Claude API hands that claim and the subtask behind it to a second agent, whose instructions are to distrust it, rebuild it with bash commands, and search for contradicting evidence. Doubt is to be resolved as refuted. Those commands execute unsandboxed locally, so add sandboxing beyond local experiments. The ruling is requested via `report_findings`, worded `refuted: <why>` or `confirmed: <why>` with the file:line or output that settled it.

```python
"Adversarially verify the subagent result below: try to REFUTE it. Re-derive the "
"claims yourself with bash rather than trusting the result, and look for evidence "
"that contradicts them. "
```